**`error.details.error_code` in Claude API Delete File errors**

`error.details.error_code` is the field of the response body that holds the specific error code when Delete File fails with one of its listed errors. Delete File is the `DELETE /v1/files/{file_id}` endpoint in the Claude API's beta reference. The field is nested: `error_code` sits inside `details`, which sits inside `error`. Values such as `cmek_key_disabled` and `organization_on_hold` are read from it.